Self-hosted sandboxes are a supported option in Claude Managed Agents. The configuration that selects one sets the type to `self_hosted`, written in shorthand as:

```
config:{type:self_hosted}
```

A second name involved in the setup is `ANTHROPIC_ENVIRONMENT_KEY`. The type value is lowercase with an underscore, while the key name is uppercase with the `ANTHROPIC_` prefix. Both names belong to the self-hosted sandbox setup of Claude Managed Agents.